**Comparison: four tempting moves in the OpenShell quickstart, and the correct ones**

The OpenShell quickstart for Claude Managed Agents, in anthropics/claude-quickstarts, confines each session's tool calls to an NVIDIA OpenShell sandbox governed by `policy.yaml`. Its setup skill, `openshell-sandbox`, warns against several choices that look reasonable.

| Situation | Tempting move | Why it goes wrong | What to do |
|---|---|---|---|
| Test commands fail in the first session | Loosen the policy | Three of the five commands are supposed to fail | Keep `enforcement: enforce` and `compatibility: hard_requirement`; both defaults let violations through |
| The sandbox refuses to start on Linux because the kernel cannot enforce Landlock | Switch to `best_effort` | The sandbox starts with no filesystem rules at all | Use a kernel with Landlock on |
| The gateway needs checking | Run `openshell status` | It exits 0 even with no gateway configured | Run `openshell sandbox list` |
| A file is being added to the quickstart directory | Name it `skill.md` or `SKILL.md` | `ant apply .` takes the whole directory for one skill resource and stops finding the agent and the environment | Never use either name there |

The first two rows are linked. Landlock is a kernel feature that the quickstart needs on Linux, and the refusal to start comes from the `hard_requirement` value in `policy.yaml`, the same value that the skill tells Claude to keep.

In the third row, the gateway is the local service that creates sandboxes. On a healthy fresh install, `openshell sandbox list` prints "No sandboxes found." and exits 0.

The fourth row concerns `ant apply`, the `ant` CLI command that creates the agent and environment by walking the directory it is given.